**I flip my UI to "Working…" as soon as `workflow_run.created` lands. A colleague says that's premature. Who's right?**

Your colleague is. In Claude Managed Agents (beta), `workflow_run.created` says only that the agent started a workflow run. The event that signals the run has begun its work is `workflow_run.status_running`, and it can arrive a while after `created`. Show "Working…" on that event.

A run can also start idle, which means paused. In that case you might receive `workflow_run.status_idle` before any running event, so your UI needs a paused state that is reachable straight from `created`. Keep its label generic, because `workflow_run.status_idle` never states why the run paused.